Consider a coding agent for a hotel reservation system. Its developer changed delegation so that the main agent, Claude Fable 5.1, no longer pauses after handing a task to a helper agent. A new problem appeared: sometimes the main agent cannot take its next step without the helper's output, and it has no way to pause for it.

Starting and waiting belong in two different tools. The tool that starts a subagent, meaning a helper, returns immediately. A separate tool is there for the lead agent to call when it needs to wait for a result. In the reservation system, the lead can launch a subagent to fix date handling, edit other modules, and call the wait tool when it needs that fix. Finished results are passed back to the lead in a later `user` message once they are ready.